**Which Claude models could you use when Claude became generally available in Microsoft Foundry, and what could they do?**

Two models were available to start: Claude Opus 4.8 and Claude Haiku 4.5. Both were offered in the Messages API, with core capabilities such as prompt caching and extended thinking. Anthropic said these support use cases ranging from coding and agentic work to complex reasoning. The lineup was described as a starting point, and Anthropic said it would continue expanding what is available in Foundry over time. For a model not yet available on Azure, Anthropic pointed customers to the "hosted on Anthropic" option of Claude in Microsoft Foundry.